**I want `AGENTS.md` to arrive as a tool result, but without waiting for Claude to ask for it. Possible?**

Yes, write the call yourself, which works with preserved thinking on the Claude API. Declare a file-reading tool on the first request, or add it later in a system message, and have your code answer Claude's calls to it. After the next user message, append an `assistant` message holding a `tool_use` block, directly followed by a `user` message whose `tool_result` has the matching `tool_use_id` and the file's text. Claude answers after that:

```json
[
  { "role": "user", "content": "Run the tests again." },
  {
    "role": "assistant",
    "content": [
      {
        "type": "tool_use",
        "id": "toolu_app_agents_md_1",
        "name": "read_file",
        "input": { "path": "AGENTS.md" }
      }
    ]
  },
  {
    "role": "user",
    "content": [
      {
        "type": "tool_result",
        "tool_use_id": "toolu_app_agents_md_1",
        "content": "The file's text"
      }
    ]
  }
]
```

Keep both messages in the history. Each new file version gets another appended pair with a fresh `id`.